**Questions and answers: working with an existing Claude design system**

**What does a design system do once it exists?**
Claude applies it to every new design and deck. It captures colors, typography, components, and layout patterns, which Claude extracted from provided assets like codebases, slide decks, or other design references. Design systems are in beta on Pro, Max, Team, and Enterprise plans; on Enterprise they are off until an owner turns them on.

**Where do I manage my design systems?**
They are managed in Settings > Design systems.

**Can an organization restrict who deletes one?**
On Enterprise plans it can. Admins are able to reserve deleting design systems for specific users, and they can do the same for publishing and for setting the organization default.

**How is a design system laid out when I open it?**
It appears as a list of sections beside the section you are reading.

**Which keys work in that view?**

| Action | Mac | Windows |
|---|---|---|
| Move into a section from the list | Return | Return |
| Move between the list and the section | Cmd+F6 | Ctrl+F6 |
| Undo a change when not in a text box | Cmd+Z | Ctrl+Z |

**Can I try out a component preview using only the keyboard?**
No. Tab doesn't reach the live component previews in a design system, which means they can't be operated from the keyboard. The name and notes of each component can be read.